**I wanted an hourly breakdown starting at 9 a.m. and my Claude for Government tenant usage key came back with `whole_days_only`. What does it want?**

Tenant usage keys, which are in beta and read usage and estimated cost across organizations through the Analytics API, work in whole UTC days. To clear this 400 error, set `starting_at` and `ending_at` to midnight UTC, and either omit `time_bucket_width` or set it to `1d`. This request uses valid boundaries for October:

```http
GET https://<claude-for-government-host>/gateway-api/v1/organizations/analytics/cost?starting_at=2026-10-01T00:00:00Z&ending_at=2026-11-01T00:00:00Z&group_by[]=organization_id
x-api-key: <your-tenant-usage-key>
anthropic-beta: analytics-usage-cost-2026-08-24
```

If you need figures by hour, use an organization's key instead of a tenant usage key.